**Q: Surely "Customer use" in the Verification Portal only means paid chatbots? We don't charge anyone.**

Price doesn't decide it, and neither does a chat box. When you get Enterprise Frontier Safeguards (EFS, in beta), the Verification Portal can ask how your company uses each organization. **Customer use** applies whenever people outside your business use your product or service, even if it's free or end users cannot prompt the model. **Internal use** means only your team uses Claude, such as for coding help.

Answer carefully, because it can take effect immediately. Switching to **Customer use** ends access that's only for internal use and can block some requests. You also can't switch back to **Internal use** yourself; that takes Anthropic support.